**Reading a label result without assuming its fields (Inference hooks, Python)**

A list of labels comes with only one of the four Microsoft Purview label outcomes that an Inference hooks file frame (the upload request sent to a Claude Enterprise AI security server; file checks are in beta) can report. Two outcomes carry an explanation, possibly `null` when no named one fits, and the fourth, `not_applicable`, carries neither. With the request body parsed into `frame`, branch on `sensitivity_labels.type` first:

```python
result = frame["file"]["sensitivity_labels"]
if result["type"] == "found":
    labels = result["labels"]
elif result["type"] in ("unreadable", "not_checked"):
    reason = result["reason"]  # None when no named reason fits
```